**`base_url` with `headers:` on a Claude apps gateway upstream**

Used together on an upstream (an inference destination in `gateway.yaml`), `base_url` sends the Claude apps gateway's requests to your proxy and `headers:` labels them. This entry reaches Google Cloud's Agent Platform through a proxy:

```yaml
upstreams:
  - provider: vertex
    region: us-east5
    project_id: example-prod
    base_url: https://upstream-proxy.internal.example.com/v1
    auth: {}
    headers:
      x-source: claude-apps-gateway
      x-proxy-token: ${PROXY_TOKEN}
```

The proxy reads `x-source`, and `x-proxy-token` carries the value of the `PROXY_TOKEN` environment variable. Both headers reach the provider unless the proxy removes them. `headers:` needs Claude Code v2.1.277 or later on each gateway replica.